**Decision guide: should Claude Tag report on a pull request or act on it?**

Claude Tag can follow a GitHub pull request from Slack in two ways, in repositories an admin granted to the channel.

**Choose a subscription when you want news.** Claude posts CI results and review activity in the thread, and GitHub is needed only for reviewing the finished change. Who opened the pull request makes no difference, so Claude can subscribe to its own draft. One message can cover the change, the definition of done, and the subscription:

```text
@Claude in acme/data-pipeline, the deprecation warnings in the export module still reference the removed legacy-dates option. Remove the stale warnings and open a draft PR. Done means CI is green and the PR links back here. Then subscribe to your own PR, and when CI finishes or a review arrives, post here and tag me if anything failed.
```

**Ask for fixes when you want the feedback handled.** Claude addresses failing CI, review comments, and change requests as they arrive, up to the point where the pull request is ready to merge:

```text
@Claude watch your PR #562 in acme/data-pipeline. When CI fails, fix it and push. When a review comment arrives, address it and push. Post here after each push saying what changed and why. Done means CI is green and every comment is addressed. I do the approving and merging.
```

Requesting a post per push keeps the progress readable in Slack. The closing sentence expresses intent only. Keeping Claude from merging requires branch protection rules that restrict who can merge.

**Settle approval either way.** A pull request that Claude opened can't be approved by Claude, though the requester can approve it. A second approval can be required separately.